**Checklist before you reuse a Managed Agents session for a second outcome**

A common pattern with outcomes in Claude Managed Agents (beta, header `managed-agents-2026-04-01`) is to build a financial model first and a written summary second, each with its own rubric for the grader to score. Go through these points before sending the second task.

- **Confirm that you need another outcome.** After the final evaluation of an outcome, the session can continue as a conversational session, which suits a follow-up question. Starting a new outcome is the other option, and it suits work that you want graded.
- **Do not overlap the two.** Only one outcome is supported at a time. Hold the second `user.define_outcome` event until the first outcome's terminal `span.outcome_evaluation_end` event has arrived.
- **Rely on the history.** The session retains the history of the prior outcome when the next one starts.
- **Record the identifier.** Each `user.define_outcome` event is echoed back on receipt with a `processed_at` timestamp and an `outcome_id`. The SDK spellings are `outcomeId` for Java, `outcomeID` for PHP and `OutcomeID` for C# and Go. The `span.outcome_evaluation_start`, `span.outcome_evaluation_ongoing` and `span.outcome_evaluation_end` events have an `outcome_id` field too, with values of the form `outc_01a...`.
- **Look at the stored results.** With the Python SDK, where `client` is an `Anthropic()` instance, retrieve the session and print each outcome's ID beside its result:

```python
session = client.beta.sessions.retrieve(session.id)

for outcome in session.outcome_evaluations:
    print(f"{outcome.outcome_id}: {outcome.result}")
```

A first outcome that met its rubric produces a line such as `outc_01a...: satisfied`.